**Where do I get integration instructions for gating agent access through our company's identity provider?**

You get them through the access request. Workload authorization grants (WAG) let an agent in Claude Managed Agents call an OAuth-protected MCP server as itself. The feature is in beta and is available by request for your organization. Using an identity provider to control which agents get that access is in beta too.

For integration details, mention your provider by name when you request access at https://claude.com/form/workload-authorization-grants. Registering your issuer URL with the MCP server's authorization server and giving your agents access there is the standard WAG setup.